Henrik's release tool can publish a new revision of a Claude skill and show its history, but fetching one particular revision doesn't work. He copied the working call and passed the skill's ID first again.

In the Anthropic TypeScript SDK, the first argument under `client.skills.versions` depends on the method. `create` (POST) and `list` (GET) act on /v1/skills/{skill_id}/versions and take the skill ID first. `retrieve` (GET) and `delete` (DELETE) act on /v1/skills/{skill_id}/versions/{version} and take the version first, followed by the parameters object.

```ts
client.skills.versions.create(skillID, { ...params })   // -> SkillVersion
client.skills.versions.list(skillID, { ...params })     // -> SkillVersionsPageCursor
client.skills.versions.retrieve(version, { ...params }) // -> SkillVersion
client.skills.versions.delete(version, { ...params })   // -> DeletedSkillVersion
```

Henrik's fix is to put the version in the first position of `retrieve`, and to check his `delete` call for the same slip.